Web search results get cited by Claude, and a developer may want identical treatment for private material, such as a library's catalog notes. In that RAG (Retrieval-Augmented Generation) setup, each claim should point back to the document's origin and name as the developer supplied them. The Claude Platform feature for this is search results: wrap every document in a `search_result` block with a `source` and a `title`, enable citations, and supported models such as claude-sonnet-5-6 return natural citations carrying both values.